The deletion webhooks `session.deleted`, `vault.deleted`, `vault_credential.deleted`, `agent.deleted`, `deployment.deleted` and `environment.deleted` in Claude Managed Agents (beta) report that a resource is gone. Webhook events carry only a `type` and `id`, and the usual next step is a `GET` call for the object. After these events no object is left to fetch, so treat the event itself as final.